Midway through evaluating a state-court demand for testimony, Fatima, counsel at a publishing house, hits a snag: the research database has little on that court's local procedure. She needs to know what choices she will be given.

For thin coverage, the subpoena-triage skill in Anthropic's claude-for-legal repository (litigation-legal plugin) scripts what Claude should say. The message opens: "The search returned [N] results from [tool]. Coverage appears thin for [rule / forum / variant]." It then offers four options:

1. Broaden the search query.
2. Try a different research tool.
3. Search the web, with results tagged `[web search — verify]` and checked against a primary source before anyone relies on them.
4. Stop here.

The message ends by asking which she would like. The skill leaves that choice to Fatima because accepting lower-confidence sources is a lawyer's decision.